When you already know what kind of Claude artifact you need, say a doc or a deck, you can choose it directly to get started. Open the Artifacts page from the sidebar, the place where all your saved artifacts live, and select the kind from the options listed under Make something new.